A developer on a video subtitling service is assembling her Go launch code from a teammate's notes. One note says to turn on asynchronous tool handling, and she searches her agent definition for a place to put it without success.

In Claude Managed Agents (beta), async tools are enabled when the session is created. A session is a run started from an existing agent and environment. The Go SDK's `anthropic.BetaSessionNewParams` has an `AsyncTools` field, a union whose `OfEnabled` variant takes a pointer to an empty params struct:

```go
session, err := client.Beta.Sessions.New(ctx, anthropic.BetaSessionNewParams{
    Agent:         anthropic.BetaSessionNewParamsAgentUnion{OfString: anthropic.String(agent.ID)},
    EnvironmentID: environment.ID,
    AsyncTools: anthropic.BetaManagedAgentsSessionAsyncToolsParamsUnion{
        OfEnabled: &anthropic.BetaManagedAgentsSessionAsyncToolsEnabledParams{},
    },
})
if err != nil {
    panic(err)
}
fmt.Println(session.ID)
```

Her change therefore goes into the `client.Beta.Sessions.New` call, next to `Agent` and `EnvironmentID`.